**What an SSH connection in Claude Science needs while Claude works**

An SSH connection in Claude Science is made from the Claude desktop app, and it depends on your computer for as long as Claude is working. Keep the computer awake and leave the app open. On the connected machine, Claude runs your own programs and your Slurm jobs (jobs for the Slurm cluster scheduler) as shell commands. Those commands run with no sandbox.